At a regional railway, an engineer lists plugins from the command line and sees the whole inventory. She then adds `--format raw` to feed the output into another program, and the count drops to a fraction.

That flag switches off automatic paging. Lists in the Plugins API for Claude Enterprise organizations arrive in pages, each with a `next_page` cursor, and the client determines who follows it:

| Client | Paging |
| --- | --- |
| List iterators in every Anthropic SDK except PHP | Request the next page while `next_page` is set |
| CLI | Does the same, except with `--format raw` |
| PHP SDK and cURL | You request each page yourself |

She can drop `--format raw` and let the CLI fetch everything. If the job moves to PHP or cURL, it must pass each response's `next_page` as `page` until the value is `null`, continuing through short or empty pages.